**Parse errors in `modelPricing`**

`modelPricing`, the managed Claude Code setting for reporting spend at your organization's rates (v2.1.242 or later), survives a partial mistake. When a row in its `overrides` map contains a rate that Claude Code can't parse, Claude Code drops that row. When `multiplier`, the factor that scales all costs, can't be parsed, Claude Code drops the `multiplier`. In both cases the rest of the setting stays in effect.